`CacheControlEphemeral` is the Claude API C# SDK type that marks content for prompt caching. To cache a system prompt, pass `System` as a `List<TextBlockParam>` and assign a new instance to the block's `CacheControl` property. The instance sets `Type = "ephemeral"` automatically, so an empty constructor call is all the code needs.

```csharp
System = new List<TextBlockParam> {
    new() {
        Text = longSystemPrompt,
        CacheControl = new CacheControlEphemeral(),
    },
},
```